# Questions and answers: filtering or grouping Claude activity by RBAC group

The Claude API's List User Activity endpoint, `GET /v1/organizations/analytics/users`, lets Claude Enterprise organizations with a `read:analytics` key look at role-based access control (RBAC) groups in two ways.

**What separates `filter[]` from `group_by[]`?**
A request with `filter[]=rbac_group_id:{id}` scopes the results to users who held that group. A request with `group_by[]=rbac_group_id` aggregates the per-member rows into rows per group.

**A member left the Research group mid-month but kept using Claude. What does a filter on Research show for `last_activity_date`?**
It shows the final day within the window that the person was active while a member of Research. Days that fail the filter are not considered, which keeps the date consistent with the row's other metrics.

**What does that field mean on a grouped row?**
It is the most recent day on which any one member of the group was active. In single-day mode it is the `date` that was requested. Organizations without last-activity reporting enabled do not receive the field at all.

**Where do science and design figures appear?**
The `science_metrics` object has five fields: `delegation_count`, `distinct_session_count`, `message_count`, `remote_compute_job_count` and `skills_used_count`. The `design_metrics` object has four: `message_count`, `distinct_session_count`, `distinct_projects_used_count` and `distinct_projects_created_count`.

**Are Word and Outlook usage reported separately?**
Yes. `office_metrics` is divided into `word`, `outlook`, `excel` and `powerpoint`. Every one of them reports `connectors_used_count` and `distinct_connectors_used_count`, `skills_used_count` and `distinct_skills_used_count`, plus `distinct_session_count` and `message_count`.

**Can a project filter be added to either approach?**
No. A `project_id` filter cannot be combined with `group_by[]` or with an `rbac_group_id` filter.